**Design note: monthly department chargeback on Claude Enterprise**

*Goal.* Every department pays for the work done in its own claude.ai projects, and finance wants monthly cost per cost code loaded into the internal ledger.

*Approach.* We will use the Usage and Cost Analytics API's reports by project and project tag, a beta feature with the header `analytics-usage-cost-2026-08-24`. It can group by project, by tag, or by both. Cost center chargeback and loading per-project numbers into our own systems are both intended uses, and the same reports can rank projects by cost or isolate one project or code.

*Tagging.* A project tag labels a claude.ai project with a key and a value. Ours is displayed as **Cost code**, which yields the key `cost_code` (lowercase, underscore for the space), with values such as `CC-4410`. Tags can be set in claude.ai or through the Admin API.

*Timing constraint.* Usage is attributed to the value in place when it occurred. A project tagged late keeps its earlier usage without a value, and a project moved to a new code leaves its earlier usage under the old one. We will therefore tag projects before work begins.

*Unallocated cost.* Grouping by the tag alone produces one row per value plus a `null` row for usage without a value. Usage outside projects lands in that row even if its chat or session is tagged, because only project tags count. Finance must decide who absorbs it.

*Billing figure.* We charge `amount`, the post-discount, pre-credit cost, and accept that it might not match the invoice.

*Alternatives considered.* The claude.ai spend by project or tag page gives totals and CSV files with no code, for the periods it offers, which suits occasional questions. Per-member spend limits are a separate need, served by the Spend Limits API.